A finance director reviewing the security plan notices that manual break-in testing is scheduled across the whole year. She asks whether anyone has shown that an AI model can shorten that work, and by how much.

One reported figure comes from Palo Alto Networks. In Anthropic's May 21, 2026 article "How our partners are putting Opus to work for cybersecurity," the company reported completing the equivalent of a year's worth of penetration testing effort in under three weeks with Claude Opus. Penetration testing means attacking systems deliberately to find their exploitable weaknesses.

Two conditions belong with the number when she repeats it. It is Palo Alto Networks' own early result, and it came from internal testing. Anthropic labeled it that way, while labeling the Wiz figures in the same list as customer production.